**Will scheduled Claude Code tasks that run in the cloud be included when I export sessions through the Compliance API?**

Generally not. The session endpoints, offered to Claude Enterprise organizations, don't return Claude Code cloud sessions, and that includes Claude Code cloud scheduled tasks. They run on cloud infrastructure instead of the user's machine, yet they aren't "remote sessions" in the Compliance API's sense. The exception is a cloud session that belongs to a project in the new projects experience, whose coverage is in beta. The remote endpoints (`/v1/compliance/apps/sessions/remote`) return sessions from four sources only: Cowork, Claude Tag, Claude Duet, and the new projects experience. Cloud runs of Cowork scheduled tasks, by contrast, are returned as `cowork_remote`.